The usage dashboard of a copywriting SaaS shows token totals that look too high for streamed responses. Its metering code adds up the token numbers from every update that arrives near the end of a stream.

The cause lies in how the Claude Messages API reports usage while streaming. A stream can include one or more `message_delta` events, which describe top-level changes to the final `Message` object, and the token counts in their `usage` field are cumulative. Each count is a running total, so summing them counts the same tokens repeatedly.

```sse
event: message_delta
data: {"type": "message_delta", "delta": {"stop_reason": "end_turn", "stop_sequence":null}, "usage": {"output_tokens": 15}}
```

In this event, 15 is the output token total so far. The dashboard should overwrite its stored value on each `message_delta` and record the latest one.